**Q: I found "Databricks Genie" in Claude's connectors directory. I assume that's the same thing as the Genie Agent Server our owner was going to add as a custom connector?**

They are separate. The Databricks Genie connector in the connectors directory connects Claude to Databricks's Genie One MCP server, which answers questions across your Databricks workspace.

The Genie Agent Server has a narrower scope. It provides natural language to SQL query translation for one Genie Agent (formerly called a Genie Space). It is one of three Databricks servers, along with the Functions Server and the AI Search Server, that an organization owner adds to Claude as separate custom connectors. The practical difference is coverage: the directory connector answers across the workspace, while the Genie Agent Server covers a single Genie Agent.